# Projects in Claude Cowork

A project in Claude Cowork is a dedicated workspace for a group of related tasks. It holds its own files, context, instructions, and memory, and it behaves the same way in Cowork as it does in Claude. This passage covers classic projects, not the new version of projects, which is in beta. Cowork projects need the latest version of Claude Desktop, which can be downloaded or updated at claude.com/download.

Four components belong to each project individually:

- **Instructions** set the tone, formatting, or rules that guide how Claude works on every task in the project.
- **Scheduled tasks** are recurring tasks specific to that project.
- **Context** is material for Claude to reference: a local folder, a linked chat project, or a pasted URL.
- **Memory** is what Claude remembers from work done in the project.

Memory is enabled for Cowork projects, so context from one task can inform later tasks in the same project. It does not travel sideways: what Claude learns in one project doesn't carry over to other projects. A project does share memory with the chats a person has outside of projects. Turning off "Use account memory", found under Memory on the project's page, keeps that project's memory separate.

A new project created in Cowork is saved to the user's Claude account, which makes it possible to pick it up from another device. One exception applies to Team and Enterprise plans without Chat and Cowork unified, which brings the combined chat and Cowork experience to those plans. There, a project created from an existing folder on the computer stays on that computer and isn't saved to the account.